A clean report arrives for a chess-coaching app on Claude Mythos 5.2: every pair of captured requests reads `MATCH`. The developer is ready to call the integration safe, forgetting that his storage layer discards Claude's reasoning before saving each turn.

Preserved thinking on Claude Mythos 5.2 checks a replayed `thinking` block against the conversation that produced it. A request that replays no block gives the check nothing to examine. For that reason the migration script `prefix_diff.py` prints a line that weighs as much as its verdict:

```text
replayed thinking blocks in the later request: N
```

With N at 0, the pair is no evidence about preserved thinking in either direction. A zero is common for the first pair of any conversation and for harnesses that strip thinking, as his does. He should read N beside each verdict and draw conclusions only from pairs where it is above zero.